# Briefing: qpdf Commands in Anthropic's pdf Skill

qpdf is one of the command-line tools documented in skills/pdf/REFERENCE.md in the anthropics/skills repository on GitHub. The purposes below are the ones that file assigns to each command.

Splitting is handled by `qpdf --split-pages=3 input.pdf output_group_%02d.pdf`, which breaks one PDF into groups of pages.

Two commands address optimization. For web delivery there is `qpdf --linearize input.pdf optimized.pdf`, which linearizes the file for streaming. For cleanup there is `qpdf --optimize-level=all input.pdf compressed.pdf`, listed as removing unused objects and compressing.

When a PDF's structure is corrupted, REFERENCE.md offers `qpdf --check input.pdf` and `qpdf --fix-qdf damaged.pdf repaired.pdf` as ways to attempt a repair. Someone debugging a file can send a detailed view of its structure to a text file with `qpdf --show-all-pages input.pdf > structure.txt`.

Encryption has three operations, which add protection, inspect it and remove it:

```bash
# Add password protection with specific permissions
qpdf --encrypt user_pass owner_pass 256 --print=none --modify=none -- input.pdf encrypted.pdf

# Check encryption status
qpdf --show-encryption encrypted.pdf

# Remove password protection (requires password)
qpdf --password=secret123 --decrypt encrypted.pdf decrypted.pdf
```

The last operation carries a condition. Decryption needs the file's password, supplied through `--password=`, so the command applies only to documents whose password you already know. The value `secret123` is the sample password used in the example.